**`CLAUDE_CODE_PLUGIN_PREFER_HTTPS`**

Setting `CLAUDE_CODE_PLUGIN_PREFER_HTTPS=1` tells Claude Code to skip its SSH probe (`ssh -T git@github.com`) and clone a GitHub `owner/repo` plugin marketplace over HTTPS. It is meant for machines that have no GitHub SSH key. The variable matters for individual plugins too: users without such a key should set it when a marketplace entry has a `github` source, or a `git-subdir` source written in `owner/repo` form.